A kitchen remodeler told a client the job would be done in a month. The permit took longer than he expected, the cabinets shipped late, and the client held him to the date anyway.

The proposal-builder skill in Anthropic's Small Business plugin handles schedules in its "Timeline" section. That section gives the start window, the duration and what the schedule depends on. It also says what would move the schedule, and the skill names permit approval, equipment lead time and customer access as examples.

The warning attached to this section is direct: "A timeline with no dependencies listed is a promise the owner cannot keep." A proposal for the remodeler's next kitchen would state when work can start and how long it runs, and would then list the permit and the cabinet delivery as things that could shift both.